**The gateway operator's role in a Mantle `400`**

The gateway operator is the person to ask when Claude Code connects to the Amazon Bedrock Mantle endpoint through a gateway and receives a `400` that names the model ID. That error means the model isn't served on Mantle, which has a lineup separate from the standard Amazon Bedrock catalog. Ask the operator which model IDs to use. The fixes for connections without a gateway are different: a Mantle-format ID, or running Mantle alongside the Invoke API.